**Q: I've inherited an Android integration with Zoom's virtual agent that opens all its links through an `openURL` command. A colleague says that route is deprecated. Is that right, and what replaces it?**

Your colleague is right, according to the partner-built Zoom plugin in Anthropic's knowledge-work-plugins repository. The Android troubleshooting page of its virtual-agent skill labels the `openURL` path as deprecated and advises against relying on this as the primary flow:

```
{"cmd":"openURL"...}
```

The page prefers an anchor or `window.open`, combined with a native interception policy, meaning the rules by which the native Android side intercepts the link. Since your inherited code sends every link through `openURL`, it uses the command as its primary flow, which is the pattern the page says to avoid.